**Q: I opened one of the matter folders that the ai-governance-legal plugin made and found a few Markdown files. What goes in each of them?**

A matter folder, `matters/<slug>/`, holds the context for one client or engagement in this plugin from Anthropic's claude-for-legal repository. It has three files and possibly one subfolder. `matter.md` records the client, the counterparty, the matter type, the key facts and the overrides, which are deviations from the practice playbook that apply to this matter. `history.md` is a dated log of events, decisions, drafts and reviews. `notes.md` is for free-form working notes. The `outputs/` subfolder stores what the plugin's skills produce for that matter, and it is optional, so a folder without it is still complete.